**File pane and attachment limits in a WSL session**

The file pane and the **+** menu can both be limited in a Claude Code Desktop WSL session, a Code tab session running inside a WSL 2 distribution on Windows. If the file pane is view-only, ask Claude to edit the file. For attachments, check the label in the **+** menu: when it shows **Add image** in place of **Add files or photos**, only images can be attached to the prompt.